A developer at a veterinary clinic chain was about to write sorting code and an email lookup for a monthly note to the ten heaviest Claude Enterprise users. Neither is needed with the cost endpoint of the Usage and Cost Analytics API, which requires the `read:analytics` scope. This Python SDK call returns one row for each member, highest spend first by default:

```python
client = anthropic.Anthropic()

cost_rows = client.beta.organization.analytics.cost.list(
    starting_at="2026-06-01T00:00:00Z",
    actor_types=["user_actor"],
    group_by=["actor"],
    limit=1000,
)
```

Every row contains `group.actor.user_id`, `group.actor.email_address` and `cost.amount`. That last field is the member's spend in minor units of the row's `cost.currency`, such as cents, so the note should convert it before showing a dollar figure.